`--google-cloud-project` and `--google-cloud-workspace-id` are `ant` CLI flags that set the project ID and the workspace ID for calls to Claude Models on Google Cloud (Anthropic managed). Their environment equivalents are `ANTHROPIC_GOOGLE_CLOUD_PROJECT` and `ANTHROPIC_GOOGLE_CLOUD_WORKSPACE_ID`. For this platform the CLI authenticates with Google Application Default Credentials, which take the place of `ant auth login` or an API key.

```bash
export ANTHROPIC_GOOGLE_CLOUD_PROJECT=...
export ANTHROPIC_GOOGLE_CLOUD_WORKSPACE_ID=...
```